**Q: What request gets me an Okta token for Claude API Workload Identity Federation, using a private key instead of a client secret?**

Send a form-encoded POST to `{OKTA_ISSUER}/v1/token`, where the issuer is your Okta custom authorization server. With `private_key_jwt` authentication, the `client_assertion` field carries an RFC 7523 JWT signed with the Okta service app's private key. In Python:

```python
import os
import httpx2


def fetch_okta_token() -> str:
    response = httpx2.post(
        f"{os.environ['OKTA_ISSUER']}/v1/token",
        data={
            "grant_type": "client_credentials",
            "scope": "anthropic.access",
            "client_assertion_type": "urn:ietf:params:oauth:client-assertion-type:jwt-bearer",
            "client_assertion": build_signed_client_assertion(),
        },
    )
    response.raise_for_status()
    return response.json()["access_token"]
```

You write `build_signed_client_assertion()` yourself. The scope `anthropic.access` is an example; any scope granted to the app works, and Okta rejects `client_credentials` requests without one. The `access_token` in the JSON response is the identity token that gets exchanged with Anthropic.